**Memory in the Agent SDK workshop's guided demo**

Memory in the guided demo, built with the Claude Agent SDK for Python, is made of two parts and needs both. The first is a tool, `save_memory(category, note)`, which the agent calls when it chooses to remember something. The second is a hook, a callback that the SDK fires on `UserPromptSubmit` to inject the remembered context automatically. The tool writes memories and the hook reads them back from `memory_store.json`.

```python
mcp_servers["memory"] = make_memory_server()
allowed_tools.extend(["mcp__memory__save_memory", "mcp__memory__list_memories"])
hooks = {"UserPromptSubmit": [memory_hook]}
```